The overall status rollup in the business-pulse skill of Anthropic's Small Business plugin gives the whole pulse report the color of its worst section. There is one override. If any individual risk names a specific customer with a dollar amount and a deadline within 7 days, the pulse rolls up to red regardless of section colors.